A systems administrator at a film production company is compiling an inventory of files mentioned in staff conversations with Claude. He wants details about each one, but he doesn't want to pull every file onto his laptop to get them.

Anthropic's Compliance API separates the description of a file from its contents. The Get file metadata endpoint handles the description:

```
GET /v1/compliance/apps/chats/files/{claude_file_id}
```

Given a file's ID as `claude_file_id`, it retrieves metadata for a file referenced in chat messages and does not download the file content. That is all his inventory requires. If he later decides he needs the bytes of one particular file, the sibling endpoint supplies them. Its path is the same with `/content` appended: `GET /v1/compliance/apps/chats/files/{claude_file_id}/content`.